SEP-2484, a Model Context Protocol (MCP) Process proposal created on 2026-03-27, listed four pieces of conformance-repository work that had to be complete before it could be marked `Final`. They were the structured traceability file format (`sep-NNNN.yaml`) and its schema, the scenario scaffolding tool, conformance harness support for a draft spec-version tag as a negotiable protocol version, and a published `MAINTAINERS.md` with the repository listed in MCP governance documentation. These items formed SEP-2484's own reference implementation checklist and are not ongoing process requirements.